Upgrades of self-hosted Claude Managed Agents from 0.17.0 or earlier have two extra database conditions that make the migration or the server fail. One is connection strings reaching different databases, fixed by aiming `store.control_database_url` and `store.listen_database_url`, where set, at the database that `store.database_url` uses. The other is running the migration through a pooler in transaction mode. Supply a direct connection for it, through `store.migrate_database_url` on Docker Compose or `migrate.database.url` in the server values file on Kubernetes.